After moving desktop settings onto a central bootstrap server, Aisha notices that Claude Desktop on 3P ignores the Azure AI Foundry gateway address the server returns. Her bootstrap server answers at `https://config.example.com`, while the gateway lives at `https://gateway.example.com`.

The cause is origin pinning. `inferenceFoundryBaseUrl`, the key for a gateway or proxy in front of Foundry (available since version 2.110.0), is origin-pinned: a URL that a bootstrap server delivers must share the origin of `bootstrapUrl`, or Claude Desktop drops it. Aisha has three ways forward. She can serve the gateway from the same origin as `bootstrapUrl`. She can set `bootstrapOidc`, which lifts the limit. Or she can set the URL in an MDM profile, the local configuration file or the Enterprise Admin Console, where the limit does not apply. A bootstrap-delivered value may also need user approval.